What if 401 errors continue even after you re-exported the `org:admin` token for your Claude Console organization? Sign in afresh, and follow that with the `export` command that fills `ANTHROPIC_AUTH_TOKEN` from `ant auth print-credentials`. The new login should match the earlier one. If you first signed in with `--admin`, use `--admin`, and if you used `--scope "org:admin"`, pass that again. The `ant` CLI command to repeat is `ant auth login`.